**"We might need it later" is not a requirement**

An interface added in case a second database arrives someday serves a requirement that doesn't exist yet. A helper function wrapped around a step performed once adds a layer with a single caller. When Claude Opus 4.5 or Claude Opus 4.6 produces code like this, prompt it to write one-time operations without helpers, utilities or abstractions, and to leave hypothetical future needs out of the design. Both instructions make up the Abstractions rule in Anthropic's anti-overengineering sample prompt.